**`startVideo()` in the Zoom Video SDK for Windows**

`startVideo()` is a method on the SDK's video helper that starts the local user's video. According to the `video-sdk/windows` skill in the partner-built Zoom plugin (anthropics/knowledge-work-plugins), failing to call it is the cause of video not showing, and the fix is to call `videoHelper->startVideo()` in the `onSessionJoin` callback:

```cpp
void onSessionJoin() override {
    // Start your own video
    IZoomVideoSDKVideoHelper* videoHelper = sdk->getVideoHelper();
    videoHelper->startVideo();
}
```